Writes and reads in Claude prompt caching follow different rules about position. A write is tied to the breakpoint, the block marked with `cache_control`, and happens nowhere else. A read has more reach: it can match at the breakpoint itself or at an earlier block, as long as that block lies within the 20-block lookback window and a prior request wrote an entry there. A position where no earlier request placed a breakpoint has no entry to read.